**Official MCP SDKs**

The MCP project publishes official SDKs for the Model Context Protocol (MCP) across multiple programming languages, and Python is one of them. These SDKs cover both sides of the protocol: a developer can use them to build MCP servers and to build MCP clients. The Python member of the family, the MCP Python SDK, generates JSON schemas for tools from Python function signatures.